**I edited a proxy setting for our Claude Enterprise MCP tunnel on Helm, and the new pod won't start. Where are its errors?**

Look in the pod's `check` container. On Helm, that is where a new pod logs its startup errors. Proxy errors in general, such as `no route for host`, `refused inner TLS handshake` or `connection from a non-loopback address`, appear in the proxy's log. Once you know the cause and edit a setting to correct it, don't stop at the edit: follow the procedure to apply the change.